**I timed a change to our Claude API calls and kept it because it was faster. So the diff is tagged "measured" now?**

Only if the change has met the eval. In a measured latency search, where many changes are weighed on an eval, the tag on each diff follows from the lever's status in the options table:

| Status | Has met the eval | Tag |
|---|---|---|
| kept, dropped, can't tell | yes | *measured* |
| kept, dropped, can't tell | not yet | *quality not checked* |
| not tried | (never ran) | *proposed* |

A kept change with timings alone is therefore *quality not checked* until it goes through the eval. The *measured* tag says nothing about whether a change won: one that was dropped, or marked can't tell, after meeting the eval is *measured* too.